**What it takes to run a Managed Agents agent on a recurring basis**

Recurring runs in the Claude Managed Agents beta need two mandatory inputs: which agent to run and which environment to use. The first is `agent`, given as a string ID, a `{type: "agent", id, version}` object or the `agent_with_overrides` form, just as for a session. The second is `environment_id`. A label goes in `name`, timing in `schedule`, opening events in `initial_events`, and `async_tools` takes a value such as `{"type": "enabled"}`. Together these fields form the CreateDeployment request, which is `client.beta.deployments.create` in the Python and TypeScript SDKs.